Wei manages a research lab and has just connected Notion to Claude Tag. When a postdoc asks Claude about the centrifuge protocol, Claude cannot get to the page, even though it sits in the lab's Notion workspace.

The first thing to check is sharing. The credential for Claude Tag's Notion connector comes from an internal integration created in Notion, and nothing is reachable until it is shared with that integration. Creating the integration and entering its secret is only part of the setup. Wei also has to share the specific pages or databases that Claude should read, such as the protocols database, with the integration. Notion's own guide to creating the credential is at `https://developers.notion.com/docs/create-a-notion-integration`.